A recipe-scaling tool for bakeries keeps staging and production in separate Claude Platform workspaces. Its developer is writing a validator for a YAML file that lists each teammate's access per workspace, and the first draft accepts values such as `developer` and `admin`.

Those unprefixed names are roles for a whole Claude Console organization. Roles within a workspace form their own set of four, and each one begins with `workspace_`:

```python
WORKSPACE_ROLES = {
    "workspace_user",
    "workspace_developer",
    "workspace_admin",
    "workspace_billing",
}
```

The validator should check per-workspace entries against this set. The Console organization list is `user`, `claude_code_user`, `developer`, `billing` and `admin`, and `claude_code_user` has no counterpart among the workspace roles. Workspace members are managed through the Admin API under `/v1/organizations/*`, although that part of the API is unavailable on Claude Platform on AWS.